**If I switch auto mode off for our organization in managed settings, that only affects new Claude Code sessions, correct? People would have to restart?**

That belief is out of date. Claude Code 2.1.341 (December 9, 2026) improved managed settings so that turning auto mode off for your organization also applies to sessions that are already running. The timing has a condition, though: a running session picks up the change soon after it next enters auto mode. Don't count on it taking effect in every open session at the instant you save the setting.